A backend developer at an education-software company wants to add Claude to a product, and his team prefers to get it as an AWS service instead of one that Anthropic operates. Claude on Amazon Bedrock is that option: developers build with Claude models through AWS's own service.

Anthropic names two kinds of customer it suits. One wants AWS as its data processor. The other wants inference, the running of the model on a request, kept in a supported geography. The option also includes select models in AWS GovCloud (US); the word "select" matters, because it does not promise every Claude model there. The developer can contrast this with Claude Platform on AWS, the developer option that Anthropic operates. To get started, Anthropic points customers to their AWS or Anthropic account team.